The `comments` skill in Anthropic's regulatory-legal plugin (claude-for-legal repository) specifies a notification for the first detection of an NPRM, a notice of proposed rulemaking. The entry is populated by the plugin's reg-feed-watcher skill, and a Slack direct message then goes to the comment decision owner. Two conditions apply: the Slack MCP must be configured, and `owner_slack` must be set. The message depends on both being true.